**Q: We're upgrading our support bot from Claude Haiku 4.5 to Claude Haiku 5.5, with thinking enabled. Does anything change for the cached conversation history?**

One thing improves. On the Claude API, Haiku models through Haiku 4.5 strip previously cached thinking blocks when a request with thinking enabled carries a regular user message, meaning one that isn't a tool result. Prompt caching matches on the prefix, so every message after the first stripped block falls out of the cache. Claude Haiku 5.5 keeps previous-turn thinking blocks by default, and that same request leaves the messages cache valid. The other families split the same way: Sonnet 4.6 and later and Opus 4.5 and later (including Claude Opus 5.6) preserve the blocks, while earlier Sonnet and Opus models strip them.